In anthropics/claude-code-playground, the pre-flight checklist `_template/PREFLIGHT.md` forbids secrets, tokens, API keys, credentials and internal email addresses in any entry. The repository's CI (its automated checks) runs a secret scan. Even so, the checklist tells contributors to check for these items themselves before opening a pull request, and to include screenshots and transcripts in that check.